On a single Tuesday, Dana, in-house counsel at a manufacturer, has three files waiting: an offer letter with a restrictive covenant, a manager's request to let someone go, and a proposal to bring on a designer as a contractor.

The Employment Counsel Plugin (`employment-legal`) in Anthropic's anthropics/claude-for-legal repository has a separate skill for each file:

```
/employment-legal:hiring-review
/employment-legal:termination-review
/employment-legal:worker-classification
```

The first, `hiring-review`, reviews the offer letter and restrictive covenants and includes a jurisdiction check. The second, `termination-review`, reviews the termination with high-risk flag detection. The third, `worker-classification`, classifies a proposed worker engagement and flags misclassification gaps, which fits the designer because that engagement is still a proposal.

These skills run when Dana invokes them. What they return is a draft for attorney review, so she verifies the findings and makes each decision herself.